**We run on Claude Platform on AWS. I was going to reuse my api.anthropic.com curl with a bearer key to read file metadata. Same command?**

The AWS form is different. On Claude Platform on AWS, the Get File Metadata request goes to a regional `aws-external-anthropic` host, is signed with AWS SigV4 (AWS request signing) for the service `aws-external-anthropic`, and sends a workspace header:

```bash
curl https://aws-external-anthropic.$AWS_REGION.api.aws/v1/files/$FILE_ID \
    -H 'anthropic-version: 2026-10-21' \
    --aws-sigv4 "aws:amz:$AWS_REGION:aws-external-anthropic" \
    --user "$AWS_ACCESS_KEY_ID:$AWS_SECRET_ACCESS_KEY" \
    -H "x-amz-security-token: $AWS_SESSION_TOKEN" \
    -H "anthropic-workspace-id: $ANTHROPIC_AWS_WORKSPACE_ID"
```

Your access key ID and secret go in `--user`, the session token travels in `x-amz-security-token`, and `anthropic-workspace-id` names the workspace. The region appears twice, in the hostname and in the `--aws-sigv4` string. The path `/v1/files/$FILE_ID` matches the one on the main Claude API.